**Q: In Zoom camera mode I can call drawParticipant with anyone's UUID and put their video in the frame, right?**

No. In the Zoom Apps Layers API, `drawParticipant` is limited to self in camera mode: it can draw only the user who is running the app. Drawing any participant is possible in immersive mode, the mode that controls the entire meeting view.

The camera mode example in the partner-built Zoom plugin's zoom-apps-sdk skill uses the call to place the user's own video as the background layer. Here `myUUID` is that user's participant UUID, and `rtWidth` and `rtHeight` are the virtual camera frame's dimensions:

```javascript
await zoomSdk.drawParticipant({
  participantUUID: myUUID,
  x: 0, y: 0,
  width: rtWidth, height: rtHeight,
  zIndex: 1
});
```

An app that needs other attendees' video has to use immersive mode.